The use-case-triage skill in the ai-governance-legal plugin (anthropics/claude-for-legal) adds three items to its output when an AI use case is classified CONDITIONAL. The first is a table of what is required before proceeding, with the columns Requirement, Owner and Done?. The second is a governance tier of Standard, Elevated or High, assigned per the practice profile at `~/.claude/plugins/config/claude-for-legal/ai-governance-legal/CLAUDE.md`. The third is an approval path stating who needs to sign off for that tier.